**Glossary: terms in the MCP tunnel client's `doctor` output (Claude Enterprise)**

**`doctor`.** A command of the tunnel client, the part of an MCP tunnel stack that connects to Anthropic. It shows the route that the client takes, which tells you whether an HTTP forward proxy is in use. With Docker Compose, run it from the deployment directory:

```bash
docker compose exec tunnel-client /tunnel-client doctor --config /etc/tunnel-client/config.yaml
```

**`path` line.** The line that has to name your forward proxy, once for each of the two `relay.anthropic.com` hostnames. When a hostname has no such line, set the proxy's address for the tunnel client. Helm installs put it under `tunnel.client.extraEnv`.

**`SKIP`.** The word that opens a `path` line. It signals no fault: the connection is tested by the `auth` check instead. The rest of the line still matters, because a passing result requires the proxy's name there.

**`auth` line.** The result of the check that tests the connection. A pass begins with `OK` for both hostnames.

**`FAIL`.** The opening word of an unsuccessful `auth` line. One occurrence isn't yet a diagnosis, since a deployment at Anthropic can cause a brief failure. Run the command a second time before changing anything. A repeat sends you to the proxy's address, the forward proxy settings and the matching message in the tunnel client errors.

**`NO_PROXY`.** A setting to inspect when a `path` line naming the proxy is missing. Delete any entry that matches the affected hostname.

**Apply the change.** The step between editing the address or `NO_PROXY` and rerunning `doctor`. Do it before you run the command again.